Recovery on a caller's behalf is something a library, proxy or gateway must disclose when it handles a prefix check failure from the Claude API. The prefix check applies to models with preserved thinking and can return a 400 error when earlier conversation content has changed. An intermediary that recovers from this error should say that it did so, because the caller's own history is not repaired and still holds the change.